**Q: What does Claude actually do inside Doppel?**

Claude powers what Doppel calls its self-healing architecture. Doppel is a social engineering defense platform available on Claude Marketplace, where it is labeled "Powered by Claude." Its listing there ties Claude directly to that architecture and describes the result for customers in these words: "your security stack gets stronger with every decision." The improvement with each decision is Doppel's own claim about its product. The listing frames it as a response to attacks becoming more sophisticated, saying that defenses should become more sophisticated too.